**Local-disk installs of Claude Code with network home directories**

A local-disk install places the Claude Code binary on each machine's own filesystem. It is one way to keep the executable readable until a session ends when home directories live on network storage, such as an NFS home mounted on several machines. A Linux package manager or your own deployment tooling can do this. A per-user npm prefix and the native installer's default directory, `~/.local/share/claude/versions/`, both sit in the home directory, so in this setup they are on the network storage.